**Introducing a new tool definition mid-conversation**

Sometimes a conversation on the Claude API needs a tool definition that it did not start with. Rewriting the existing tools would fail the prefix check, the preserved-thinking test for changed earlier content, and invalidate prior thinking blocks with `tool_schema_changed` or `tool_set_changed`. An append-only route leaves the history intact and delivers the definition at the end. That route is in beta: with `inline-tools-2026-09-15` enabled, append a `tool_addition` holding the new definition.